**I have a stale Claude Tag domain entry's ID. Is that enough for the Python SDK to delete it?**

You need two IDs: the entry's own (`apr_` prefix) as the first argument, and the ID of its Bundle (`capp_` prefix) as `bundle_id`.

```python
client = anthropic.Anthropic()

deleted = client.beta.organization.claude_tag.bundles.domains.delete(
    "apr_01Tk7mWb4XcQ9dF2yLs8Vn3e",
    bundle_id="capp_011CZkZjLP1cWxj5EtMmdgbq",
)

print(deleted.bundle_domain_id)
```

The returned object's `bundle_domain_id` names the entry that was removed. A domain entry allows or blocks Claude's requests to a host, and deleting either kind can widen Claude's network access, since the environment might permit what the entry stopped. The Claude Tag API is in beta for Claude Enterprise organizations only, and the Enterprise Admin API key in `ANTHROPIC_API_KEY` needs the `write:claude_tag` scope to make this change.